A site reliability engineer built a dashboard that sorts failed Claude Code requests by HTTP response code. One bar is labeled "blank", and she suspects her pipeline is dropping a field.

The pipeline may well be fine. On the OpenTelemetry event `claude_code.api_error`, which Claude Code logs when an API request to Claude fails, `status_code` holds the HTTP status code as a number, and it is absent for errors that aren't HTTP errors, such as connection failures. She can relabel the blank bar "non-HTTP failures" and read the `error` message on those records for detail.

Her second panel shows how hard Claude Code tried before each failure was logged. That comes from `attempt`, the number of attempts made. The count includes the initial request, so a value of `3` means the first try plus two more, not three retries.